Anyone reading a prep document that mentions missing analytics would assume work is outstanding, which is untrue when the advisor simply has not agreed to save a portfolio. For that reason the Data Note, Executive Summary and Portfolio Review carry no mention of the omission. The advisor learns the cause from one line in the closing chat message, which explains that these analytics need a saved portfolio and describes what a yes would lead to. This split between a silent document and a brief chat note is set by `/pre-meeting`, a skill in Anthropic's Claude for Financial Advisors plugin.